Dmitri tests a booking website for a hotel chain and starts Claude Code with extra options, `--chrome --debug`. When he quits for lunch and comes back, he copies the command printed at exit, and in the past he has had to remember and retype those options himself.

Claude Code 2.1.317 improved that printed line, the "Resume this session with" hint shown at exit. The hint now repeats the flags the session was launched with and places them ahead of `--resume`.

In Dmitri's case, a session launched with `--chrome --debug` ends with a hint that carries `--chrome --debug` before `--resume`. He can copy it as it stands, and the resume command includes the flags he started with.